**I thought the Claude Java SDK needed a Java class to describe structured output. My schema only exists as data, so am I stuck?**

No class is required. Structured outputs accept a raw JSON schema, which you assemble with `JsonOutputFormat.Schema.builder()`. Add each top-level keyword (`type`, `properties`, `required`, `additionalProperties`) through `putAdditionalProperty`, wrapping the value in `JsonValue.from(...)`. Next, place the schema in a `JsonOutputFormat`, place that in an `OutputConfig`, and hand it to `MessageCreateParams.builder().outputConfig(...)`:

```java
JsonOutputFormat.Schema schema = JsonOutputFormat.Schema.builder()
    .putAdditionalProperty("type", JsonValue.from("object"))
    .putAdditionalProperty("properties", JsonValue.from(
        Map.of("venue", Map.of("type", "string"))))
    .putAdditionalProperty("required", JsonValue.from(List.of("venue")))
    .putAdditionalProperty("additionalProperties", JsonValue.from(false))
    .build();

OutputConfig outputConfig = OutputConfig.builder()
    .format(JsonOutputFormat.builder().schema(schema).build())
    .build();

MessageCreateParams createParams = MessageCreateParams.builder()
    .model(Model.CLAUDE_OPUS_5_6)
    .maxTokens(1024)
    .outputConfig(outputConfig)
    .addUserMessage("Extract the venue: The meetup is at Harbor Hall.")
    .build();
```

Any nested object also needs `additionalProperties` set to `false`, and unsupported schema features produce a 400 error.